**Effort sweep, baselines and inherited instructions**

An effort sweep runs your own evals across effort levels, and it should be repeated once Claude Fable 5.2 replaces Claude Fable 5. Cost and latency get measured afresh as well, producing a new baseline for `claude-fable-5-2`. The last item is a review of whatever text comes along unchanged: system prompts, skills and other instructions were designed for earlier models, so each deserves a check against the new one.